**Zero coding skills. Is a portfolio site with Claude realistic, and how long does it take?**

**Answer:** Yes, it's realistic. You can build a portfolio webpage with Claude and learn how to deploy it live on the internet without writing a line of code yourself. Claude Academy lists "Create a custom webpage" as a personal use case for Claude and puts it at about 15 minutes. Claude writes the page from the resume, project files and design inspiration you upload, and you can ask it to guide you through publishing. Allow for some extra back and forth, because getting to a final design can take iteration after the first version.